While preparing an onboarding session, Tomasz, who trains new staff at a logistics company on the Team plan, gets a question from a colleague: are the rules looser when someone talks to Claude out loud, since nothing is typed?

He can answer no. Voice mode is Claude's beta feature for spoken conversations, offered on the Free, Pro, Max, Team and Enterprise plans through Claude Mobile, Claude Desktop and the web. Anthropic's usage policy stays fully enforced there, and all the standard systems for detecting model misuse and enforcing the policy actively monitor voice interactions. Tomasz doesn't need a separate list of what's allowed for speech. He can tell new hires that the usage policy applies when they tap the sound wave symbol and speak, just as it does when they type.